**Q: If the prior-auth skill from Anthropic's healthcare repository can't verify the provider's NPI, it denies the request, doesn't it?**

Not under the default policy. In Lenient Mode, the default set in the `references/rubric.md` file of the Prior Authorization Review Skill (anthropics/healthcare on GitHub), an unverified provider NPI, the provider's identifier, leads to a PENDING recommendation. The accompanying step is to request provider credentialing documentation. Provider verification is the first check in the rubric's order, ahead of code validation and medical necessity. A DENY for an unverified provider comes only with Strict Mode, which an organization enables by editing the rubric and changing that row's action from PENDING to DENY.